**README: Local Setup for Four Services That Call Claude**

Every service in this repository reaches Claude Models on Google Cloud (Google managed) through the Anthropic client SDK for its language. Complete the shared step once, then install the dependencies for the service you're working on.

**Shared step.** Install the gcloud CLI, which you need for local development. The SDK clients authenticate with Application Default Credentials, and if yours aren't set up yet, you might need to run:

```bash
gcloud auth application-default login
```

**`gateway/` (TypeScript).** One dedicated package supplies the `AnthropicVertex` client:

```bash
npm install @anthropic-ai/vertex-sdk
```

**`orders/` (C#).** This language also has its own Vertex package. The class name carries a suffix, `AnthropicVertexClient`:

```bash
dotnet add package Anthropic.Vertex
```

**`search/` (Java).** Java connects through `VertexBackend` and takes a pair of dependencies, both at version 3.27.0. The Gradle build declares:

```kotlin
implementation("com.anthropic:anthropic-java:3.27.0")
implementation("com.anthropic:anthropic-java-vertex:3.27.0")
```

A Maven build would list the same group, `com.anthropic`, with the artifacts `anthropic-java` and `anthropic-java-vertex` at that version.

**`scheduler/` (Go).** The entry point in Go is `vertex.WithGoogleAuth()`, and two paths have to be fetched:

```bash
go get github.com/anthropics/anthropic-sdk-go/v2
go get github.com/anthropics/anthropic-sdk-go/v2/vertex
```

**A common slip.** People who begin with the TypeScript or C# service get used to a single install line and then add only one dependency in Java or Go. If you move between services, check that both Java dependencies and both Go paths are present before you build.